**Code Review: Sending System Context While a Managed Agents Session Awaits a Tool Result**

The change under review is Python code for Claude Managed Agents. The agent has called a custom tool, and the session is idle with `stop_reason: requires_action`, the state in which it is blocked on a `user.custom_tool_result` or a `user.tool_confirmation`. Before answering the tool call, the handler makes this request:

```python
client.beta.sessions.events.send(
    session.id,
    events=[
        {
            "type": "system.message",
            "content": [
                {"type": "text", "text": "The user's current timezone is America/New_York."},
            ],
        },
    ],
)
```

**The payload is well formed.** A `system.message` appends system-level context to the session on primary models that support it, such as Claude Opus 4.8 or Claude Haiku 5.5. Its `content` field allows between 1 and 1000 text items, and this event has one.

**The timing is the defect.** In the `requires_action` state, a lone `system.message` is rejected until the pending tool events are resolved. The event is accepted only when it comes after a tool result event within the same request.

**Requested change.** Build one `events` list. Put the `user.custom_tool_result` event, which provides the result of the custom tool call, first, and place the `system.message` after it. Alternatively, resolve the pending tool events and send the context afterward.

**On pairing it with a user message.** Adding a `user.message` to the request does not ordinarily get around the block, because that combination is rejected too. Async tools are the exception: with them, a `system.message` may also follow a `user.message` in the same request.